An antiques marketplace uses one agent to research makers' marks online and edit listings. A second agent reads seller comments from an inventory system connected over MCP, and it can archive items there. The developer asks what each one needs on Claude Managed Agents (beta).

The first agent combines webpages and search results with the power to write files or change records. Its web tools should be turned off, or limited with `allowed_domains` to sites the marketplace operates or trusts.

The second reads MCP results, and the same advice covers repository files. Enable only the tools it needs. Put `always_ask`, which holds each call for approval, on an MCP tool that writes in either of two cases: its changes cannot be undone, or text in a tool result, such as a seller's comment, should not be enough to make it run.